A nursing student on Claude Free spent part of an evening in October 2026 answering survey questions from Anthropic. A classmate asked what the answers would be used for, and whether the student's account details played any part.

The survey ran on Anthropic Interviewer, a research survey tool offered on consumer products such as Claude Free, Pro and Max. When a session is completed on or after September 29, 2026, Anthropic may use the participant's responses for research and improvements. The same applies to the participant's account information, so the student should tell her classmate that both may be used. Anthropic's Privacy Policy gives more detail on how interview data is handled. Sessions completed at other times are described in a separate Anthropic Privacy Center article.